Log retention and redaction, least privilege for the process that runs tools, environment key custody and rotation, egress limits, and container hardening all belong to the operator in one Claude Managed Agents mode. In that mode the agent loop remains on Anthropic's orchestration layer while bash, file operations and code run in a container you control. It is the self-hosted sandbox, selected by creating an environment with `config.type: "self_hosted"`.